If Code sessions on an SSH host failed to start after computers moved to Claude Desktop v18.57950.2 (2026-12-09), a missing Claude Code version was one possible cause. This affected organizations whose administrators put Claude Code on the hosts by hand or supply it from their own mirror, and who needed to add the new version ahead of the update. No new SSH helper was needed, since b64ef881a84fdc08c3d2de36e2d39269e388a0bd carried over. The version that the release bundled and the hosts needed was Claude Code 2.1.341.